**Forum thread: will a model upgrade break my domain list on AWS?**

*Question.* My hiking-trail agent runs as a Claude Managed Agents session on Claude Platform on AWS. Its `web_search` tool has an `allowed_domains` list, so it can reach only the park and trail sites that I named. I plan to change the Claude model, and I also want to grow the list from 50 sites to about 80. What should I worry about?

*Accepted answer.* The model change is safe as far as domain restrictions go. Support for them is given as all models in every listed pairing of API and platform, for the Messages API and Managed Agents equally.

Your platform is covered too. Claude Platform on AWS offers domain restrictions on `web_search` and `web_fetch` through both APIs. The Messages API route is Available, and the Managed Agents route is in Beta. That Beta label is not particular to AWS. Wherever Managed Agents is listed for this feature, it is in Beta and requires the `managed-agents-2026-04-01` beta header, so keep sending that header after the upgrade.

The 80 sites are the real obstacle. On a Managed Agents agent toolset, an `allowed_domains` or `blocked_domains` list tops out at 64 domains. The Messages API differs from Managed Agents on this point, so a long list that you have seen in a Messages API request tells you nothing about what the toolset takes.

*Follow-up from the asker.* Is 64 a total for the whole agent?

*Reply.* It is counted per list. `web_search` and `web_fetch` each carry their own list, and each of those lists may hold 64 domains. Your `web_search` list has room for 14 more sites, so choose which of the 30 new ones matter most.